Reversia's first version ran on a conventional machine translation engine, before the Shopify translation platform was rebuilt on Claude. That engine produced overly literal output and made significant errors when it processed HTML content. Adding a new language to a store still required two to three weeks of manual work, spent coordinating translations, verifying internal links and checking that nothing had been missed.